**How much of the speedup required spending?**

A test run that combines a tighter output format with a paid speed option may look impressive, yet it hides how much of the gain came free. Showing the result of the no-cost changes alone, next to the paid result, makes the purchase clear. The extra spending also has to fit inside the project's cost limit, and the timings have to come from the project's own traffic. These conditions apply to fast mode, the Claude API option behind the `speed` request field.